**Placing (728, 273) on a 1920x1080 screenshot**

A standard-tier Claude model (any model besides Claude 4.7 and later) sees a 1920x1080 screenshot at 1456x819. A returned point of (728, 273) maps to (960, 360) on the original, because 728 × 1920 / 1456 = 960 and 273 × 1080 / 819 = 360. A y of 830 would first be limited to 819 and then map to 1080. These are the clamp and rescale steps for Claude API coordinates: after clamping, `x_original = x * original_width / resized_width` and `y_original = y * original_height / resized_height`.